**Approvals that don't come from a second person**

An approval requirement can be met on GitHub without an independent human looking at the code. The requirement may ask for nobody, the author may fill the only seat, a bot may be eligible, an account run by a script or agent may be treated as a person, or seats may stay filled after new commits are pushed. In Claude Approvals these cases correspond to `seats: 0`, `seats: 1`, a `from` list admitting bots, a machine user, and a `reuse` that keeps seats after a push. All five apply even with the policy enforced and the check required.